**Q: I'm building a dashboard of exact file counts from Claude Code's retention sweep event. Can I trust `artifacts_deleted` and `files_retained_fresh`? And should I alert when the second one isn't zero?**

Read both as lower bounds. On `claude_code.retention_sweep` (Claude Code v2.1.227 or later), `artifacts_deleted` totals the items deleted across the data directories the sweep covers, session files included. It is a floor because some sweeps record an entire removed directory tree as a single item, and a few cleanup passes add nothing to the counter.

`files_retained_fresh` counts files that were inspected and left alone because they are still inside the retention period set by `cleanupPeriodDays`. Only per-file sweeps contribute to it, so it is a floor too. An alert on it isn't warranted: a nonzero value is the normal steady state.